An MCP app, as the `build-mcp-server` skill defines it, is a remote HTTP Model Context Protocol (MCP) server that also carries UI resources, meaning interactive widgets rendered in chat. The skill, part of the mcp-server-dev plugin in anthropics/claude-plugins-official, lists rich pickers with search, charts, live dashboards and visual previews as examples. It says such an app is built once and renders in both Claude and ChatGPT. Most MCP apps are remote, but one can ship as MCPB, a local server bundled with its runtime, if the UI needs to drive a local app.